**Q: I figured the newer Claude Fable 5.2 would be pricier than Claude Mythos 5. How do they really stack up?**

Claude Fable 5.2 is the cheaper of the two, and its knowledge is more recent:

| | Claude Fable 5.2 | Claude Mythos 5 |
| :-- | :-- | :-- |
| Input per million tokens | $8 | $10 |
| Output per million tokens | $40 | $50 |
| Reliable knowledge cutoff | June 2026 | January 2026 |

On limits and thinking they match. Each has a 1M-token context window and 128K tokens of maximum output. Each also runs always-on adaptive thinking, where the model decides how much to think, steered by the effort parameter, which defaults to `high` on the Claude API for both. Claude Mythos 5 requires verification through an Anthropic program.